**How to tell whether Claude actually thought about a request**

Send two requests through one configuration on Amazon Bedrock: a quick factual question with a known answer and a hard multi-step problem. On a model with adaptive thinking, such as Claude Sonnet 5 with `display` set to `summarized`, the easy one usually returns quickly with little reasoning and the difficult one gets noticeably more. Each reply should hold reasoning content plus final text, unless encrypted thinking arrives in `redactedContent`. The reasoning should work on the question instead of repeating it. These checks verify extended thinking, which an accepted thinking flag alone does not.